**Q: Given a Managed Agents session object from Amazon Bedrock, how can I tell whether it is multiagent and which agents it can spawn?**

Check `agent.multiagent`, the resolved multiagent orchestration configuration on the session returned by the beta Claude Managed Agents API on Amazon Bedrock. It is null when the agent is single-threaded.

Otherwise it is a `BetaManagedAgentsBedrockSessionMultiagentCoordinator` object with `type: "coordinator"`. A coordinator is an agent that may spawn other agents as session threads, and its `agents` array is the roster of those it may spawn. The array holds full agent definitions rather than bare IDs, so an agent entry shows fields such as `name`, `model`, `system`, `tools`, `skills`, `mcp_servers` and `version`.